`sip_phone:read:admin`, `sip_phone:write:admin` and `sip_phone:master` are Zoom's classic OAuth scopes for SIP phones, as listed in the Zoom plugin's oauth skill (anthropics/knowledge-work-plugins). The read scope views all users' SIP phone information and covers only List SIP phones. The write scope covers Enable SIP phone, Update SIP phone and Delete SIP phone, yet List SIP phones is not among its APIs. The master scope applies to sub accounts and covers all four: list, enable, update and delete.